How do you tell Claude that a library's study-room function exists and what it takes as arguments? A developer at a public library first tried pasting the function's signature into the user message as a paragraph of prose.

The Claude API has a dedicated shape for this, the tool definition, which has three fields. `name` identifies the tool. `description` says what it does, and Claude weighs it against the patron's request when determining whether to call the tool. `input_schema` is a JSON Schema object, with `"type": "object"`, `properties` and `required`, that describes the arguments Claude should pass. In Python:

```python
tools = [
    {
        "name": "reserve_study_room",
        "description": "Reserve a library study room for a time range.",
        "input_schema": {
            "type": "object",
            "properties": {
                "title": {"type": "string"},
                "start": {"type": "string", "format": "date-time"},
                "end": {"type": "string", "format": "date-time"},
            },
            "required": ["title", "start", "end"],
        },
    }
]
```

This list goes into the `tools` parameter of `client.messages.create`.